**NumPy as the ranking tool for Voyage AI vectors**

NumPy is enough to rank documents against a query in Python once both have Voyage AI embeddings:

```python
import numpy as np
import voyageai

vo = voyageai.Client()
documents = ["Rivers provide water and habitat.", "Photosynthesis produces oxygen."]
query = "What do plants release?"
doc_embds = vo.embed(documents, model="voyage-4", input_type="document").embeddings
query_embd = vo.embed([query], model="voyage-4", input_type="query").embeddings[0]

similarities = np.dot(doc_embds, query_embd)
retrieved_id = np.argmax(similarities)
print(documents[retrieved_id])
```

`np.dot` gives one score per document, and `np.argmax` returns the index of the highest score. Those scores are also cosine similarities, because Voyage AI normalizes its embeddings to length 1.